**Worked example: asking Claude a question from PHP**

A developer wants a command-line PHP script that sends one question to the model `Model::CLAUDE_OPUS_5_6` through the Claude Messages API and prints the answer. She starts with an empty directory and installs the Anthropic PHP SDK through Composer. The same command pulls in Guzzle, constrained to version 7:

```bash
mkdir claude-quickstart && cd claude-quickstart
composer require "anthropic-ai/sdk" "guzzlehttp/guzzle:^7"
```

Her script, `quickstart.php`, loads the installed packages through `vendor/autoload.php` before using any SDK class:

```php
<?php
require 'vendor/autoload.php';

use Anthropic\Client;
use Anthropic\Messages\Model;
use Anthropic\Messages\TextBlock;

$client = new Client();

$message = $client->messages->create(
    model: Model::CLAUDE_OPUS_5_6,
    maxTokens: 1000,
    messages: [
        ['role' => 'user', 'content' => 'How do I find recent news on wind power?'],
    ],
);

foreach ($message->content as $block) {
    if ($block instanceof TextBlock) {
        echo $block->text . PHP_EOL;
    }
}
```

Three imports do the work. `Anthropic\Client` is constructed with no arguments, `Anthropic\Messages\Model` provides the model constant, and `Anthropic\Messages\TextBlock` is the class of a piece of text in the reply.

The call to `create` uses PHP named arguments, and the token limit is written in camelCase as `maxTokens`. Her question goes in as an associative array with `role` and `content` keys, nested inside the `messages` array.

The reply arrives in `$message->content` as content blocks, so she tests each one with `instanceof TextBlock` and echoes its `text` property followed by a newline. With her credentials already in place, from either `ant auth login` or the `ANTHROPIC_API_KEY` environment variable, she runs the script:

```bash
php quickstart.php
```